Getting a measurable improvement over the cheapest effort level took 3.2 times the spend in one of Anthropic's research tests: `high` beat `low` by 3.3 points, with a 95% interval of 1.7 to 4.9. The step to `medium` showed no such result. It scored 55.0% at $2.20 USD per task against 54.5% at $1.50 USD, a pre-rounding difference of 0.6 points whose interval (-0.6 to 1.8) includes zero. These numbers describe pre-release Claude Fable 5.2 on the 44 fully graded tasks of DeepResearch Bench II.